**Why a new workspace suits a customer's own key**

Data that already exists in a Claude Platform workspace remains under Anthropic's key. For that reason, an organization bringing its own Google Cloud KMS key ideally picks a fresh workspace, and the workspace has to be one that retains data. Claude Enterprise customers prepare differently: they learn in advance which features will be switched off or behave differently. Both checks belong to the preparation for customer-managed encryption keys (CMEK).